`voyageai` is the official Python client library for VoyageAI's suite of embedding models. The Claude Cookbook tutorial "How to build a RAG system using Claude and MongoDB" (March 6, 2024) installs it in Step 1 and later creates a client with a VoyageAI API key read from Google Colab secrets:

```python
import voyageai
from google.colab import userdata

vo = voyageai.Client(api_key=userdata.get("VOYAGE_API_KEY"))
```